`user.message` is the event type that carries a user's message to a session in the Anthropic PHP SDK. It goes in the `events` array of `$client->beta->sessions->events->send()`, a method in the client's beta namespace whose first argument is the session ID. The event's `content` is a list of blocks, such as a `text` block. If an OpenTelemetry span is active during the call, the SDK span and the API span nest under that span.

```php
$client->beta->sessions->events->send(
    $session->id,
    events: [
        [
            'type' => 'user.message',
            'content' => [['type' => 'text', 'text' => 'Summarize the open issues']],
        ],
    ],
);
```